**Containing the outlier runs in an agent workload**

When an agent's spending is dominated by a small number of very expensive runs, two limits on Claude Platform address it. Set a session budget in Claude Managed Agents, remembering that the amount is in cents ("500" means $5). Pair it with the limit that stands behind free-win levers such as prompt caching and tradeoff levers such as effort alike: the workspace spend limit.